**Walkthrough: comparing two summarisation prompts with a pairwise judge**

A developer has a current prompt and a candidate prompt for summarising meeting notes with the Claude API. An LLM judge, a model used as the grader, will compare the two summaries for each case.

The first draft always showed the current prompt's summary first, under the heading "Baseline". That invites two biases. A fixed order exposes the result to position bias, and naming a response "baseline", "reference" or "human" invites label deference. This Python helper removes both:

```python
import random

def make_pair(current, candidate):
    items = [("current", current), ("candidate", candidate)]
    random.shuffle(items)
    shown = {"A": items[0][1], "B": items[1][1]}
    key = {"A": items[0][0], "B": items[1][0]}
    return shown, key
```

The judge sees only `shown`, with neutral letters in an order drawn afresh for each case. The harness keeps `key` to map verdicts back. Scoring both orders and averaging would also counter position bias.

Next, the developer drops the single overall verdict in favour of atomic metrics, `{correct, formatted, concise}`, with one judge call for each. Separate scores reproduce better, calibrate more easily and show where the prompts differ.

Finally comes calibration. A colleague independently labels 40 cases, and on the clear-cut ones the judge agrees 72% of the time for `concise`. That is well below the mark of about 90%, so the judge prompt for that property gets another iteration before its scores influence the choice of prompt. The agreement figure goes into the report.